An administrator named Viktor publishes his team's plugin as a zip file on an internal web server. Each machine currently runs a script that downloads and unpacks it before the agent starts, and he would like to retire the script.

The Claude Agent SDK for TypeScript can install a plugin from that file. Version 0.3.224 added a `source: 'archive'` plugin config variant to `Settings` for installing plugins from a zip over HTTPS. It takes a `url` and an optional `sha256`:

```ts
{
  source: 'archive',
  url: 'https://example.com/team-plugin.zip',
  sha256: '<sha256 value>'
}
```

Viktor points `url` at the HTTPS address of the zip. He can include `sha256` or leave it out, since it is optional. The machines need SDK version 0.3.224 or later.